**What counts as a loop or output change**

"Loop and output changes" names a middle group of Claude API latency levers with three members: reducing input tokens, changing the agent loop and reducing output tokens. What defines the group is its risk. Every member alters either the material the model sees or the text it writes. An eval, meaning a test of the application's results, therefore has to check each of these changes. By default the group is tried after request and display settings and before tradeoffs.